Total leads generated, marketing qualified leads (MQLs), pipeline contribution and customer acquisition cost (CAC), presented with a summary broken out channel by channel, are the measures used when a report has to look across all marketing channels at once. In Anthropic's knowledge-work-plugins repository, the Marketing plugin's performance-report skill attaches this list to the report type it calls the overall marketing report.